Inferred vs. Read is section 3 of the analyst handoff template in the prospect-intake skill of Anthropic's Claude for Financial Advisors plugin. It records the origin of each figure, whether an account, holding or value. A figure is read off a file, with the file cited; taken from a tool's record of a dated conversation; or inferred, with an explanation of how.

```
| Figure | Source |
|---|---|
| [account/holding/value] | [read off file — cite file] / [from [tool]'s record of the [date] conversation] / [inferred — explain how] |
```